**Worked Example: The Meeting Joins, but the Screen Is Black**

A developer embeds a meeting in a single-page application (SPA) with the Zoom Meeting SDK for web, using Client View. The join succeeds, yet the browser shows only the app's own shell over a dark area. The Meeting SDK troubleshooting guide in the partner-built Zoom plugin for Claude covers this situation.

The first suspect is layering. The Zoom UI may have rendered and then been covered by the SPA layout, a modal or a fixed header. The guide says this happens mostly in Client View, and occasionally in Component View, the other web mode, when the container is mis-sized or overlaid. For Client View, the developer makes the root container `#zmmtg-root` fill the viewport and sit above the app shell:

```css
#zmmtg-root {
  position: fixed !important;
  top: 0 !important;
  left: 0 !important;
  right: 0 !important;
  bottom: 0 !important;
  width: 100vw !important;
  height: 100vh !important;
  z-index: 9999 !important;
}
```

Suppose the area stays black. The guide asks the developer to stay critical and lists three more possibilities. Camera permission may have been denied or no video started; its video entries treat a black screen from denied permission by requesting camera permission, and video that does not start by closing other apps that hold the camera. A Component View container may be `display:none` or have `height: 0`, which does not apply to this Client View build. Global CSS resets may also be breaking Zoom's layout.

The developer then finds `* { margin: 0; }` in the stylesheet. The guide links resets like this to a missing toolbar or controls and says not to use that rule, so the developer scopes the styles to the app's own elements. If video later appears but looks poor, the guide points to low bandwidth and a network check.